A data engineer has several Claude Code workers chasing a broken nightly import, all inside one terminal window. One of them is examining the wrong table, and he has been asking the coordinating session to relay a correction.

He can message that worker himself. He is using Claude Code agent teams (experimental, turned on with `CLAUDE_CODE_EXPERIMENTAL_AGENT_TEAMS=1`) in the in-process display mode, where every teammate runs inside the main terminal. The lead's terminal lists teammates in the agent panel below the prompt input. To reach one:

1. Use the up and down arrow keys in the agent panel to select the teammate.
2. Press Enter to view it.
3. Type to send it a message directly.

The message goes to the teammate without passing through the lead. In-process mode works in any terminal.